At Nikolai's logistics company, all model traffic passes through an internal service before it leaves the network. A developer reports a `401` error with wording Nikolai has never seen from Anthropic, and signing in again leaves it unchanged.

The developer's Claude Code setup has `ANTHROPIC_BASE_URL` pointing at an LLM gateway, the intermediary that receives Claude Code's requests and passes them upstream. In that configuration, the text after `401` in the API error is the gateway's message, not Anthropic's, and `/login` doesn't change it. The fix is to correct the credential that the gateway expects.

If that credential proves correct and every request still fails with a `401`, Nikolai's next check is whether the gateway and its upstream accept tool search fields, which Claude Code sends by default: `defer_loading` tool fields, `tool_reference` blocks and the `anthropic-beta` header that enables them.